Rania, a backend developer at a furniture retailer, has been asked to give warehouse and store staff a chat assistant for back-office work. Before committing, she wants to know which piece of code actually runs when an employee sends a message.

In Anthropic's `commerce-agents` repository, the merchant agent is the one a business's staff use to run the back office, and its turn loop on the Messages API is the package `merchant_agent_runtime`, kept in the directory `merchant-agent/runtime-messages-api`. Its class `MerchantAgent` splits the work in two. Once, it builds the static prompt and the tool array. Then on every turn it prefetches the merchant context and memory facts, streams the model, executes tool calls concurrently through `merchant_agent.executor`, and yields events. Rania's staff portal does not run the loop itself; it renders the events that `MerchantAgent` yields.